The request succeeds, yet the label never shows up where a property management company's staff now work. The developer is still sending the identifier he saved months ago, before the maintenance team upgraded its claude.ai project.

An upgrade archives the classic project and creates an upgraded project in the new projects experience, with its own ID. Both IDs work with Claude Platform's project tag endpoints (beta), which explains why nothing failed. They refer to different projects, though. A tag set with the classic ID after the upgrade stays on the classic project and doesn't reach the upgraded project.

New work runs in the upgraded project, so tagging that work requires the upgraded project's ID. He copies it from the project's claude.ai URL, after `/project/` and before any question mark, and sets the tag again with that ID.